**Surely cloud sessions in the Compliance API carry more telemetry than desktop ones? I'm after usage figures and details about the host.**

They don't. Local sessions (on users' machines) and remote sessions (in the cloud) share the same two gaps in the Compliance API for Claude Enterprise. Neither includes host and device metadata, meaning things like terminal type and workspace paths, and neither includes token usage or cost.

OpenTelemetry logging for Cowork and Claude Code supplies both kinds of data. If token usage and cost are what you want, there is a second option: the Claude Enterprise Analytics API reports them. Among the three options of local sessions, remote sessions, and OpenTelemetry logging, only OpenTelemetry gives you terminal type and workspace paths.